**Steps to add a custom tool to Claude on Bedrock? Short version please.**

There are five, as taught with Python in the Claude with Amazon Bedrock course:

1. Write the tool function, a plain Python function that does the work.
2. Create a JSON schema specification for it, which tells Claude what arguments the function requires and when and how to use it.
3. Call Claude with that schema.
4. Run the tool when Claude requests it.
5. Provide the results back to Claude.

Writing the function and the schema gets you only through step two. The remaining three steps are the exchange between your server and Claude, and they end with Claude using the tool's result to formulate its response to the user.